**Our Python agent uses `anthropic.Anthropic(max_retries=10)`. What matches that in Go, Java and Rust?**

Go takes an option function, while Java and Rust use a builder. Each of these creates a Claude API client with 10 retries.

```go
anthropic.NewClient(option.WithMaxRetries(10))
```

```java
AnthropicOkHttpClient.builder().fromEnv().maxRetries(10).build()
```

```rust
anthropic::ClientBuilder::from_env().max_retries(10).build()?
```

The setting is worth carrying over if your agent runs an async tools loop, where slow calls get a `"running"` result first and their final result later. The Python SDK's default is 2 retries, and at that level a short API overload would end the loop while a call is still running. In Rust, keep the trailing `?` after `build()`.